Users who have not yet written a hookify rule can look at example rule files kept in the plugin itself. When `/hookify:list` finds that no rules are configured, its message ends by pointing to where those samples are stored. In the hookify plugin from Anthropic's claude-plugins-official GitHub repository, that location is the plugin's `${CLAUDE_PLUGIN_ROOT}/examples/` directory.